OAuth Client ID Metadata Documents, adopted for the Model Context Protocol by SEP-991 (created 2025-07-07), require one extra piece of infrastructure from a client: a metadata file hosted behind an HTTPS URL, which then acts as the client ID. SEP-991 lists this as a risk that matters especially for local clients, because without the mechanism a client could be strictly a desktop application. The proposal expects the burden to be low. Serving a static JSON file is fairly straightforward, and most known clients already have a webpage that advertises the product or offers download links.